# Questions and answers: the end of Auto mode's built-in check

These answers concern Claude Desktop on 3P (third-party). In Auto mode, Claude decides which actions need approval, and Claude Code's built-in safety check reviews actions until Anthropic ends it.

**Which model runs the built-in check?**
The one set in the string key `autoModeClassifierModel` (since 5.11492.0), or Claude Code's choice if the key is unset.

**Which values are valid?**
Give the provider's ID for an Anthropic model, and add it to `inferenceModels`, if that is set, and to any group's model list. A model that the provider refuses makes the check block all actions it reviews. The IDs of Claude Opus 5, Sonnet 5.5 and Opus 5.5 are ignored, and weaker models may let through what the default would stop.

**Should the key stay after the check ends?**
No. Up-to-date app versions will not use that model for reviews, so delete the setting at that point, once everyone has updated.

**What if a needed check in Auto mode then returns no result?**
Code either asks the user or refuses. The Claude tab and scheduled tasks refuse.

**Will modes other than Auto send session details to the provider?**
After the check ends they can, for browser actions, wherever Auto mode is allowed. The details include folder paths and a user name.

**Does `autoModeEnabled: false` end all provider checks?**
No. Shell commands in the Claude tab's Manual mode are still checked by the provider then, other than on older Bedrock models and gateways with server-side checks off.